Before writing a nightly reporting job, a data engineer at a publishing house wants to confirm from the terminal that he can pull activity figures for his organization's Claude chat projects. He needs the smallest request that shows whether his access works.

That request goes to Get Chat Project Usage, a beta analytics endpoint of the Claude API. The minimal call is a GET with two headers and no query parameters:

```bash
curl https://api.anthropic.com/v1/organizations/analytics/apps/chat/projects \
    -H 'anthropic-version: 2026-10-21' \
    -H "Authorization: Bearer $ANTHROPIC_API_KEY"
```

The organization has to be on a Claude Enterprise plan, and the key stored in `ANTHROPIC_API_KEY` needs the `read:analytics` scope. All query parameters are optional, so he can add them later: `date` selects a UTC day, and `limit` sets the page size from 1 to 1000, with a default of 100.